Suppose a developer pasted some text into Claude Code several prompts ago, and the organization's AI security server, which evaluates the whole transcript, now denies each new request under Inference hooks (Claude Enterprise). The prompt to return to is the one where that text first entered the session. After picking it, the developer selects **Restore conversation** if the option is offered, and the old prompt reappears in the input field, ready to be edited or cleared. The command that lets the developer select that prompt is `/rewind`.